**Showing a draft while it is still being written**

In a newsletter editor, Claude saves articles by calling a tool whose input holds the whole article text. Writers watch a spinner until that input is complete, and the developer wants the words to appear in the preview pane as they are produced.

Fine-grained tool streaming on the Claude API fits, because it streams tool inputs as they are written. It also puts a duty on the client: the code has to handle invalid or partial JSON. The editor's preview therefore cannot assume that what it has received so far will parse, and it needs a path for input that is incomplete or malformed.

How to stream the inputs, where the feature is available and how to handle such JSON are explained at `https://platform.claude.com/docs/en/agents-and-tools/tool-use/fine-grained-tool-streaming.md`.